Diego filtered his organization's telemetry export targets down to a single workspace and got back an entry that never mentions that workspace anywhere. He suspects the filter is broken.

It is working as designed. On the Claude API's List Telemetry Destinations endpoint (`GET /v1/organizations/telemetry_destinations`), the `workspace_ids[]` filter returns destinations that cover a requested workspace, and coverage can arise in three ways:

- The destination's `workspaces.type` is `all`.
- The destination's `include` list contains the workspace.
- The destination's `exclude` list does not contain the workspace.

In the first and third cases, the workspace ID need not appear in the destination at all. Diego can read the `workspaces` field of the surprising entry to see which rule applied. A value of `{"type": "all"}` explains it directly, provided the ID he sent belongs to one of his organization's workspaces.